Losing the ability to seed the `Assistant` turn (prefilling) on Claude 4.6, later models and Claude Mythos Preview leaves a Claude API developer with a check to make: does the target model support structured outputs? If it does, that feature is one available replacement. If it does not, structured outputs is ruled out, and the remaining replacement that Anthropic names is to describe the format through system prompt instructions.